**Questions and Answers: What Brex Reported About Claude Code and Productivity**

**Where do these claims come from?**
They appear in "How Brex improves code quality and productivity with Claude Code," an Anthropic article dated October 30, 2025. Three people at Brex, the intelligent finance platform, were interviewed: Senior Content Designer Andy Reed, Head of Data & Analytics Sumeet Marwaha, and Hércules Gimenes, Software Engineering Lead on the Product AI team.

**How large were the productivity gains?**
Teams reported improvements of 3-4x with Claude Code, Anthropic's agentic coding solution. The figure applies to specific tasks and was reported by the teams themselves.

**Did every interviewee say it saved time?**
No. Gimenes said he does not think Claude Code saves him time. What it gives him is more refinement of the problem: "You can try three approaches for the same problem during the same amount of time, and after the third approach, you have a much clearer understanding and a much cleaner interface."

**What did the engineer's job become?**
Gimenes called the change "a mindset shift." The engineer leaves the driver's seat, reviews the changes that Claude introduces, and guides the vision and direction. According to the article, this moved Brex engineers away from implementation details and toward architecture and problem-solving, with the result described as "Better code, not just faster code."

**How widely was Claude Code used?**
Adoption stood at 50% across the org when the article appeared. Marwaha was hoping to reach 100% adoption by month's end.